**Order of parallel Tool Use blocks in Programmatic Tool Calling**

Tool Use blocks, the entries in a Claude API response that record individual tool calls, do not necessarily follow the order in which Claude's code created the calls when those calls run in parallel. The November 2025 Claude Cookbook example of Programmatic Tool Calling (PTC), where Claude's code calls tools in the Code Execution environment, showed the mismatch with `claude-sonnet-4-6`. The Python script listed its IDs this way:

```python
exceeded_ids = ['ENG001', 'ENG003', 'ENG007']
```

It launched the `get_custom_budget` calls in parallel with `asyncio.gather`, and the blocks came back as ENG003, then ENG001, then ENG007.